Files in the Claude Files API are fixed once uploaded: they cannot be modified, and they cannot be renamed. Changing a file's content therefore means replacing the file. Upload a new file with the revised content, which receives its own unique `file_id`, and delete the old one with `DELETE /v1/files/{file_id}`.